**Our on-call runbook needs an owner for each kind of tool call in Claude Managed Agents. Which calls run in our code?**

The tool type decides it, with one exception tied to the environment.

- Prebuilt Claude Agent tools (`agent_toolset_20260401`) are run by Anthropic. The exception is a `self_hosted` environment, where your worker supplies and runs the file and bash tools. `web_search` and `web_fetch` always run on Anthropic's servers.
- MCP tools (`mcp_toolset`), which are capabilities exposed by connected MCP servers, are run by Anthropic's orchestration layer.
- Custom tools are run by your application, which handles each call and returns the result.

Your runbook therefore covers custom tools in every setup, plus the file and bash tools if you chose `self_hosted`.